Each regulatory regime that applies to an AI system is analyzed on its own, in a separate subsection. For a given regime in the company's regulatory footprint (its recorded list of regimes), the write-up names the tier and cites the controlling provision by pinpoint. It then identifies prohibited practices triggered, lists obligations with citations, gives effective or enforcement dates, and flags anything ambiguous or open to interpretation. That is the design of Section 6, Regulatory classification, in the default AI impact assessment template of the aia-generation skill (ai-governance-legal plugin, anthropics/claude-for-legal).